At least two Tier-1 SDKs must have reference implementations before the Model Context Protocol (MCP) Interceptors Working Group meets that success criterion of its 2026-04-21 charter. What gets implemented is the interceptor, a proposed primitive for validating or transforming agent context at points such as tool calls and resource reads. A developer asking which languages the criterion names will find Go and C#. Each had its own entry among the group's active work items, and each entry carried the status In Progress in that charter.